Keeping watch on FDA actions, trial readouts and press releases for a defined set of entities is a monitoring task. In the approach described on one Claude marketplace listing, a monitor tracks particular entities, the signals are limited to those entities, and every signal arrives with its source attached. The listing calls this proactively monitoring opportunities and presents it as a capability of the Maven Bio connector.